# Questions and answers: adding context to a Claude Text to SQL prompt

These answers draw on the Claude Cookbook guide "Text to SQL with Claude" (September 23, 2024), which converts natural language questions into SQL and uses retrieval augmented generation (RAG) to pull relevant schema entries from a vector database.

**We manage our data with dbt. What can we reuse?**
Data catalog details can go into the prompt. The guide lists table overviews taken from dbt `.yml` files, explanations of columns including calculations or business rules, relationships and lineage between tables, data quality checks and expectations, and how often data is updated, which matters for time-sensitive queries.

**Is nontechnical information useful to Claude?**
The guide suggests adding it as business context: the ways the organization uses the data, the analyses people commonly perform, and the important metrics derived from it.

**What should happen when a schema changes?**
Set up a system that updates the vector database on schema changes, so that retrieval reflects the current database.

**Can retrieval match on more than table names?**
Context-aware embeddings are the suggested experiment. Table relationships and usage patterns are embedded along with the names to improve search relevance.

**What did richer prompting cost in the guide's measurements?**
In a recorded run on the older models Claude 3 Haiku and Claude 3.5 Sonnet, latency, tokens and cost rose with each technique added: few-shot examples, then chain-of-thought reasoning, then RAG. Claude 3.5 Sonnet averaged 309 tokens, a latency of 1887 and a cost of 0.020 with the basic prompt. With all three techniques the values were 984, 4614 and 0.050. That run compared those prompting techniques only, and current models need a fresh evaluation.